No API key is required, sign-in happens through OAuth, and a free plan exists: these are the access terms stated in one Claude marketplace listing for social-media publishing. The host api.antwork.io is where the included MCP connector connects. Both the connector and the plugin that bundles it carry the name Antwork.